**Matching a local CA file to the one on an MCP tunnel**

To tell whether the certificate authority (CA) shown on a Claude Enterprise MCP tunnel's page is the same as your local file, compare SHA-256 fingerprints. This matters when you bring your own certificates, both while adding a CA and while confirming that it's active. Change to the directory containing `ca.crt`, and this OpenSSL 3 shell pipeline gives the local value, in lowercase and without colons:

```bash
openssl x509 -in ca.crt -noout -fingerprint -sha256 | cut -d= -f2 | tr -d : | tr A-F a-f
```